**Does a long prompt raise the output price too?**

*I figured Claude Haiku 5.5's long-prompt pricing only touches input tokens, since it's the prompt that's long.*

Both rates change. Claude Haiku 5.5 has two sets of prices, and the length of the prompt decides which set a request gets. A prompt of 100,000 tokens or fewer is billed at $0.10 USD per million input tokens and $0.50 USD per million output tokens. Once the prompt goes over 100,000 tokens, the long-prompt prices apply: $0.50 USD per million for input and $2.50 USD per million for output. Each long-prompt figure is five times its counterpart. To learn which set covers a given document, use token counting with the `claude-haiku-5-5` model.